**Does the SDK keep tag filters out of the URL?**

*The `tags` parameter looks like JSON, so I assumed the SDK sends it privately in a body, unlike cURL. True for the Usage and Cost Analytics API?*

No. The SDK and the `ant` CLI turn your parameters into the same URL forms you'd write by hand, so a tag filter's keys and values can still appear in request logs.

Three parameters cover this beta feature (header `analytics-usage-cost-2026-08-24`). `group_by` (CLI `--group-by`) takes whatever would follow `group_by[]=`, such as `tags.claude_project[cost_code]`. `claude_project_ids` (CLI `--claude-project-id`) takes project IDs. `tags` (CLI `--tags`) nests each key and its values under `claude_project`:

```json
{"claude_project": {"cost_code": ["CC-4410"]}}
```

Grouping by the tag, within the grouping limits, keeps the value out of the URL but not the key.